**Q: I've done one Evidence session before with the claude-for-legal law-student plugin. What will the wrap-up show when I finish this one, and will it compare me to last time?**

The report at the end of a run of the `session` skill gives your score as X/N with a percentage, a list of the questions that you missed with subtopic tags, the subtopics where you were weak in this session, and what the study plan now recommends next. The comparison won't appear yet. The skill adds the pattern versus prior sessions on the subject only if the history holds 2 or more prior sessions, and you have one.